**Restricting reads and bypass permissions mode in Claude Desktop**

Two restrictions became available to Claude Desktop administrators on 2026-09-04, in version v1.46388.1. To block reads outside working directories, the managed configuration key is `blockReadsOutsideWorkingDirectories`, written as `workspace.blockReadsOutsideWorkingDirectories` in JSON. To disable bypass permissions mode, the key is `disableBypassPermissionsMode`, written as `workspace.disableBypassPermissionsMode`. Each takes a boolean. The flat names are for MDM, and the `workspace` paths are for non-MDM users or Bootstrap.